**I'm on our company's Team plan and "Automatically approve" isn't in my Cowork mode selector. Also, a tool I set to "Always allow" keeps prompting me. Bug?**

Both may come from organization settings. On Team and Enterprise plans, your admin controls whether Claude Cowork's "Automatically approve" mode is available and whether new tasks start in it. When the admin turns it off, the mode doesn't appear in your selector at all. Your organization may also require per-task approval for write-capable connector tools, and in that case your "Always allow" preferences may not apply. Your admin can tell you how these are configured.